**New to this. What should I have lined up before connecting GitHub Actions to the Claude API with Workload Identity Federation?**

You need access on both sides, plus one identifier.

- **GitHub:** a repository in which you can edit workflow files and grant the `id-token: write` permission, which a job needs before GitHub issues it an identity token.
- **Claude Console:** permission, within your Anthropic organization, to create service accounts, federation issuers and federation rules.
- **Organization ID:** your Anthropic organization's ID, shown on the Console's Organization page at `platform.claude.com/settings/organization`.

Get familiar with the three Console resources as well. The federation issuer registers GitHub's token issuer, the federation rule determines which workflow runs can authenticate, and the service account is the target that the rule points to.